A cinema chain's subtitle checker calls the Claude API from a back-office network where outgoing traffic is denied by default. Staff also want to use claude.ai on a Team plan, and the developer must tell the network team which destinations to open.

The list to send is Anthropic's inbound IP addresses, the ones a network connects to in order to reach the Claude API, Claude Console and claude.ai (including Team and Enterprise plans):

```text
160.79.104.0/23
153.61.224.0/22
2607:6bc0::/48
```

The first two are IPv4 ranges and the third is IPv6.

Two limits apply. Claude Console and claude.ai also load resources from other hosts that these addresses don't cover; sign-in, for example, loads a browser check from hCaptcha. And API requests on Claude Platform on AWS or Claude Models on Google Cloud (Anthropic managed) go to the cloud provider's endpoint, so these addresses don't apply to them.